**Does Australia's eSafety Commissioner have any real teeth, or does it just hand out advice?**

It has legal powers. The eSafety Commissioner, the Australian Government's independent online safety regulator, protects Australians by using those powers, and it does so via its complaints reporting schemes. The reach is wide: the powers are used across most online services and platforms. Note the word "most", which stops short of every service. Producing advice is a separate function that the Commissioner also carries out. Claude users can find these functions listed in Anthropic's Claude Help Center article on compliance with Australia's Digital Industry Standard (DIS Standard).